Elena governs Claude Code on her Linux servers with managed settings. Developers want to continue server-side conversations in Claude Desktop with `/resume`, available on Amazon Bedrock from Claude Desktop 6.28899.6, and she needs to know whether her settings allow it.

When an SSH host has Claude Code managed settings, they must hold the session to Amazon Bedrock, in one of two ways. The first is an `allowedProviders` list containing only `bedrock` and `mantle`:

```json
{ "allowedProviders": ["bedrock", "mantle"] }
```

The second is no such list at all, together with this setting:

```json
{ "parentSettingsBehavior": "merge" }
```

A list that names any other provider fails the condition, and so do settings with neither the list nor the merge value. This requirement applies only to hosts that have managed settings, whether they run Linux or macOS.